**The five system prompt flags in Claude Code**

Claude Code's CLI has five flags for customizing the system prompt, and each works in both interactive and non-interactive modes. Four of them set the text:

- `--system-prompt` replaces the entire default prompt with the text you pass.
- `--system-prompt-file` replaces it with the contents of a file.
- `--append-system-prompt` adds text after the default prompt.
- `--append-system-prompt-file` adds a file's contents after the default prompt.

The fifth, `--system-prompt-snapshot`, governs whether a conversation keeps the text it started with.

```bash
claude --system-prompt-file ./prompts/review.txt
```